Two game developers compare notes after a meetup. One mentions a Claude Code slash command that she runs at home on her Max subscription. The other tries it at work, where he signs in through his studio's Enterprise organization, and finds that he doesn't have it.

The command is `/big-bets`, and its availability depends on the claude.ai plan:

- **Max and Ultra:** available
- **Team:** available on Premium seats
- **Pro and Enterprise:** not available

Enterprise does not include every feature of the other plans, and `/big-bets` is one that it lacks. To run the command in Claude Code, he would need to sign in with a claude.ai account on Max or Ultra, or hold a Premium seat in a Team organization. A Team seat that isn't Premium doesn't qualify, and neither does a Pro subscription.